Assuming that the latest version wins on both price and quality will sometimes be wrong. In Anthropic's coding benchmarks, no within-family Claude upgrade reduced tasks solved and most lowered cost per solved task, but there were exceptions on cost. Two upgrades solved more SWE-bench Pro problems at a higher cost per solved task: Claude Opus 4.8 to Claude Opus 5, and Claude Fable 5.1 to Claude Fable 5.2 at `high` effort. On a research benchmark, a lower cost per task at every effort level came with a lower score for Claude Fable 5.2 against Claude Fable 5.1.